Suppose a supplier quotes "$410 for 200" instead of a price per piece. Claude does not divide it to fill `unit_price`; that field is left null and the words are stored in `as_quoted`, since the mandated bid format is meant to spare the buyer an afternoon of such normalising. Likewise, tooling built into the piece price never becomes a $0 tooling line, and the record says `tooling_in_unit_price: true` instead. Both cases come from the "Map, never normalise" rule in the supplier-quote-request skill of Claude for Manufacturing.